**Q: I keep seeing "CMA Memory" mentioned. What does CMA stand for, and when did the TypeScript SDK pick this up?**

CMA stands for Claude Managed Agents. The Anthropic TypeScript SDK added CMA Memory as a public beta in version 0.91.0, released on 2026-04-23.

A related addition came in version 0.110.0 (2026-07-02), which added the `agent-memory-2026-07-22` beta header. Take care with the two dates: the header's name ends in 2026-07-22, while the SDK release that added it is dated 2026-07-02. Copy the header value exactly as written, and use 0.110.0 or later if you want an SDK version that includes it.